JSON schemas in a Claude Messages API request sometimes cannot be compiled at the moment the request arrives, most often because the organization has used up its schema compilation limit. The `retry-after` header says how long to wait before trying again. `POST /v1/messages` signals this with a 429 status, and the code that separates it from other 429 errors is `schema_compilation_rate_limit_exceeded`.